# Troubleshooting: A Custom Claude Skill Uses More Tokens Than Expected

**Symptom.** A custom skill, meaning an organization-authored package of instructions for Claude, has a short `SKILL.md`, yet it adds far more tokens than that file contains once the skill becomes relevant.

**Check the folder.** Look for other markdown files at the top level:

```
report-style/
├── SKILL.md
├── REFERENCE.md
├── EXAMPLES.md
├── TROUBLESHOOTING.md
└── CHANGELOG.md
```

**Likely cause.** A skill may hold any number of markdown files in its root directory. The Claude Cookbook custom skills notebook published October 15, 2025 states that all of them are loaded, not only `SKILL.md` and `REFERENCE.md`. A long changelog or examples file therefore counts too.

**Why it appears at that moment.** Skills use progressive disclosure, a three-stage loading scheme meant to optimize token usage:

1. Metadata, the name and description, is always visible.
2. Instructions load when the skill is relevant.
3. Resources, the scripts and files, load as needed during execution.

In that notebook, stage two covers every `.md` file in the skill, and the recommended size for the stage is under 5,000 tokens.

**Fix.** Add up all the root-level markdown rather than `SKILL.md` alone, then trim or remove files until the total is under 5,000 tokens. This figure is a recommendation.

**What to keep while trimming.** `SKILL.md` must still have its YAML frontmatter and its markdown instructions. Those instructions need clear guidance for Claude, examples of usage, and any constraints or rules, so cut version history and duplicated explanation before cutting these.